**My three-statement model won't balance. How does the audit-xls skill handle the balance sheet?**

At model scope, its whole-workbook audit, the audit-xls skill in Anthropic's anthropics/financial-services repository (earnings-reviewer plugin) has three balance sheet tests. Total Assets must equal Total Liabilities + Equity in every period. Retained earnings (RE) must roll forward as Prior RE + Net Income − Dividends = Current RE. In an M&A model, goodwill and intangibles should flow from the acquisition assumptions.

When the balance sheet doesn't balance, Claude is told to quantify the gap per period and trace where it breaks. The skill puts this ahead of everything else, stating that "nothing else matters until this is fixed."